**Q: Planning to bump our executor from Sonnet 5.5 to Claude Sonnet 5.6. Advisor stays on Sonnet 5.5. Anything to watch for?**

Yes: change the advisor too, or the request fails with a `400 invalid_request_error`. The advisor tool (beta) pairs an executor, set in the top-level `model`, with an advisor it consults for guidance, set in the tool's `model`. Claude Sonnet 5.6, the best combination of speed and intelligence, doesn't accept Claude Sonnet 5.5 as advisor. Claude Opus 4.8 and Claude Opus 4.7 are also off its list.

Ten models are accepted: Mythos 5.2, 5.1 and 5, Fable 5.2, 5.1 and 5, Opus 5.6, Opus 5.5, Opus 5, and Sonnet 5.6 itself (`claude-sonnet-5-6`). That last one is your only choice if the advisor should remain a Sonnet model.